Checkmarx One is where the Checkmarx application security platform tracks the status of findings, triage, and remediation. Checkmarx's Claude Marketplace listing presents this capability as a "Unified view," alongside detection, prioritization, and remediation. Its purpose, in the listing's words, is that "security and development teams are always looking at the same picture."